**Describing Claude Platform resources as code**

A team that keeps its configuration in files gains a history of changes and a place to review them. Claude Platform offers two tools for working this way, and both raise the question of credentials.

The first is `ant apply`, a command of `ant`, the Anthropic CLI. For agents, environments, skills, memory stores, vaults and deployments, it is the recommended way to maintain version-controlled files. Several mechanisms shape how such a repository looks. Each resource kind has a defined file layout, and the command infers what kind of resource a given file describes. One file can refer to another by path. The command also uses a file named `claude-lock.json`. Because there is a documented setup for continuous integration (CI), a team that wants `ant apply` in a pipeline has a published pattern to follow.

The second tool is Terraform. Claude Platform resources can be placed under Terraform management, and resources that already exist can be imported. The credentials that Terraform needs are not uniform: they depend on the kind of resource, so a plan that spans several kinds should check the requirement for each one.

Authentication on Claude Platform comes in three forms. A developer can use an API key, sign in through an interactive OAuth login, or use Workload Identity Federation, abbreviated WIF. A team setting up either tool should settle which of these options applies to each place where the tool runs, such as a developer's laptop and a CI job.